A developer is filling in an architecture diagram for a podcast-editing assistant and reaches a blank box. If the app sends only new messages each turn, where does the rest of the conversation sit, and for how long?

With message threads, a Messages API beta enabled by the `message-threads-2026-08-12` header, the API holds it. A thread's contents are the conversation, the system prompt and the tools. They live in memory, encrypted under a server-managed key, and are never written to durable storage. The API deletes them no more than 1 hour after the thread's last use.

Message threads are not eligible for zero data retention (ZDR). That status applies to threads alone: turning them on has no effect on the use of other ZDR-eligible features. The diagram should also show the app's own copy of the messages, which is needed for resending after a thread expires.